Whether a support case goes to an AI agent or a human can be decided from two signals: how complex the case is and the customer's sentiment. Claude powers this intelligent routing in a product that also applies it to real-time response generation and enhancement, and to dynamic ticket categorization, where meta-prompting adjusts to the unique taxonomy each customer uses. Anthropic's case study attributes these capabilities to Assembled Assist, built by Assembled.